**Q: Our editors fact-check every summary Claude writes from the documents we give it, and hunting for the supporting lines takes forever. Anything built in?**

Use Citations. With this Claude Platform feature, Claude's answers about your documents cite the exact passages that support each claim.

The granularity is what helps your editors. Support is attached claim by claim, and it points to a specific passage instead of a whole document. If a summary says that a project's launch moved to spring, the citation leads to the lines in your document that say so. An editor can go to that passage, compare it with the claim and move on to the next one.